The `timeZone` key, which makes Claude Code show interface times in an IANA time zone of your choice, has no row in `/config`. It has to be written into a settings file, and any of the four will do: `~/.claude/settings.json` for the user, `.claude/settings.json` for the project, `.claude/settings.local.json` for local settings, or the managed settings that an organization deploys. Claude Code v2.1.257 or later is required.

```json
{
  "timeZone": "UTC"
}
```